**`because of custom retention settings` in a Claude API 401**

The full message `CORS requests are not allowed for this Organization because of custom retention settings` appears only when a data retention arrangement, such as zero data retention (ZDR), is what blocks a request sent directly from a browser. Every other organization or workspace setting that blocks browser requests gives the ending `because of its settings`. With either ending the credential is not the problem, and no edit to the browser request helps. Make the Claude API call from your own back end.